**Typing the large-window model by name**

Noor, a backend developer, is mid-session in Claude Code on Opus 4.6 and is about to pull in dozens more files. She wants to switch to the version of that model with far more room by typing a command directly.

Claude Code selects a 1 million token context variant when the `[1m]` suffix is appended to a full model name or to an alias:

```text
# Full model names
/model claude-opus-4-6[1m]
/model claude-sonnet-4-6[1m]

# Alias
/model opus[1m]
```

With an alias, the suffix applies to whichever model the alias resolves to. On the Anthropic API `opus` gives Opus 5.6, which already has a native 1M window, so `opus[1m]` wouldn't select Opus 4.6 for Noor. She uses `/model claude-opus-4-6[1m]`. Access to the Opus 4.6 and Sonnet 4.6 variants depends on the plan.